**JWT-SVIDs are good for a day, right? I planned to refresh the file with a nightly job.**

A nightly refresh won't keep up. SPIRE's built-in default lifetime for a JWT-SVID, the signed token that carries a workload's SPIFFE identity, is 5 minutes. A workload that uses Workload Identity Federation to reach the Claude API therefore needs its token rotated continuously.

spiffe-helper is the sidecar utility made for that job. It opens a connection to the SPIRE Agent socket, requests a JWT-SVID for the audience you configure, saves the token to a file, and fetches a replacement before the current one expires. For Anthropic, the audience is always `https://api.anthropic.com`. Your application is pointed at the token file through the `ANTHROPIC_IDENTITY_TOKEN_FILE` environment variable.